Suppose a Model Context Protocol (MCP) client on revision `2026-07-28` supports an optional extension that the server lacks, or the reverse. The obligation falls on the side that has the extension, which MUST either drop back to the core protocol or refuse the request with a suitable error. Authors of extensions SHOULD describe the expected handling, known as the extension's fallback behavior, in their documentation.